**What text will my users see when the Claude Tag API refuses a Bundle change because of customer-managed encryption keys?**

That depends on the code. In the beta Claude Tag API (Claude Enterprise organizations only), `cmek_operation_unsupported` has one of two messages, where braces mark a part that varies:

```text
{field}: entries cannot be added through this API for an organization that uses customer-managed encryption keys
```

```text
this API stores no {credential or domain} for an organization that uses customer-managed encryption keys
```

The code `cmek_not_ruled_out` has the same pair with one change: "may use" replaces "uses".

```text
{field}: entries cannot be added through this API for an organization that may use customer-managed encryption keys
```

```text
this API stores no {credential or domain} for an organization that may use customer-managed encryption keys
```

Both codes have status `400`.